**Q: I always feel awkward nagging people about money. I figured the firm reminder in Anthropic's Small Business plugin shuts the door on any reply, since otherwise you end up apologizing. Have I got that right?**

No. The firm reminder example in the plugin's invoice-chase skill invites a reply and still contains no apology. Near the end of the sample email to a made-up repeat late payer, the owner writes: "If there's a question about this invoice, reply to this email and I'll sort it out quickly." The example lists this line among the reasons the email works, describing it as leaving the customer a professional out without being apologetic. The customer can raise a question about the invoice, while the payment deadline and link remain in the message.